# How the auto mode classifier in Claude Code decides what is "outside"

Auto mode is a permission mode in which Claude Code works without stopping for routine permission prompts. In place of those prompts, tool calls pass through a classifier. The classifier blocks any call that it judges to be irreversible, destructive, or aimed at something outside your environment.

The classifier does not act first. Claude Code's permissions system evaluates a call, and the classifier follows as a second gate. An organization that wants Claude's matching calls stopped before the classifier runs writes `permissions.deny` rules in managed settings.

## The starting trust boundary

With no configuration, the classifier trusts two things: the working directory and the remotes configured for the current repository. This boundary is narrower than most companies' infrastructure. A push to your company's source-control org or a write to a team cloud bucket may be ordinary work for you, but such actions are blocked until the destination is added to `autoMode.environment`.

## Widening the boundary

The `autoMode` settings block is how you describe your organization to the classifier. It names the repos, buckets, and domains that you trust, so that routine internal operations stop being blocked. It is also the home for rules that should hold across projects, such as trusted infrastructure or organization-wide deny rules.

Within that block, `autoMode.environment` is the field that defines trusted infrastructure. You can write its entries yourself, or run the following command in Claude Code to generate them:

```
/auto-mode-setup
```